**Q: Using `AsyncAnthropic` on 1.x, my raw response's `parse()` hands me a coroutine where I used to get a message. What else changed like that?**

On async clients of the `anthropic` Python SDK 1.x, `.with_raw_response` returns `AsyncAPIResponse`, and its body-reading methods `parse()`, `json()`, `text()` and `read()` are all coroutines. Each needs its own `await`. The three 0.x expressions translate like this:

```python
r = await client.messages.with_raw_response.create(...)
message = await r.parse()    # 0.x: r.parse()
body_text = await r.text()   # 0.x: r.text
body = await r.read()        # 0.x: r.content
```

Notice that `text` also turned from an attribute into a method, and `content` is replaced by `read()`. Plain attributes such as `.headers` and `.status_code` are never awaited.